The full-screen view of the Claude Security plugin, opened with `claude-security --tui`, has two software requirements. First, the `claude-security` command must be available on Linux or Windows. The command does not run on macOS, and WSL 2 is not supported. Second, Node.js 18 or newer has to be on the `PATH`. The plugin's TUI.md advises using Node.js 22.13 or newer where possible, since that version's permission model is more complete.